**Starring a project in Claude**

Starring a project places it among the starred items in the left side panel of your Claude account for quick access. There are two ways to do it. On the "Projects" page, click the three dots ("..." button) on the project's upper right corner and select "Star" from the menu. From inside an open project, click the star icon in the upper right corner.